**Briefing: The Six Reference Files Behind tax-season-organizer**

In the repository anthropics/knowledge-work-plugins, the small-business plugin's tax-season-organizer skill keeps its detailed material in six reference files. The skill prepares US federal quarterly estimates and year-end 1099 packages for an accountant's review, and each file supports a different part of that work.

**The math.** `reference/calculation-assumptions.md` contains the full tax math and the 2025 bracket table. It also walks through self-employment (SE) tax and covers YTD-vs-annualized treatment and missed quarters. Its brackets, wage base and due dates are 2025 figures. For a different year, the skill tells Claude to say so before showing any number, then cite current figures from IRS.gov or ask the owner.

**The documents.** `reference/output-formats.md` sets out the document structure for both deliverables, the quarterly summary and the 1099 package.

**The data.** `reference/connector-queries.md` explains how to pull figures from five ledgers, which are MYOB, NetSuite, QuickBooks, Xero and Zoho Books, and from PayPal, Square and Stripe. It includes the vendor-level fallback. The skill notes that QuickBooks may return only category-level totals with no payee breakdown, in which case the user needs to export a Transaction List by Vendor.

**The pitfalls.** `reference/gotchas.md` collects Good / Bad patterns for common failure modes.

**The worked examples.** There is one for each mode. `reference/examples/quarterly-estimate.md` works through a quarterly estimate, and `reference/examples/year-end-1099.md` works through year-end 1099 prep.